# Worked example: two tenants on a local Kubernetes cluster

Suppose you plan to offer a Python Claude Agent SDK research agent to several customers and want to confirm that one customer can't reach another's conversation. Multi-tenant production is one of the cases that the Kubernetes tier (tier 3) of the Claude Cookbook recipe "Hosting your agent" is built for. The others are regulated environments and deployments needing full control over networking, isolation and cost.

No cloud account is required, because the tier runs end-to-end on a local kind cluster:

```bash
cd hosting/kubernetes
ANTHROPIC_API_KEY=sk-ant-... ./kind-quickstart.sh
```

The quickstart prints bearer tokens for two demo tenants, alice and bob. Below, `ALICE_TOKEN` and `BOB_TOKEN` hold those values, and `GATEWAY` holds the address of the gateway, which listens on port 8080.

Alice starts a session, which is one conversation:

```bash
curl -N -s -X POST "$GATEWAY/sessions/demo-1/messages" \
-H "Authorization: Bearer $ALICE_TOKEN" \
-H 'Content-Type: application/json' \
-d '{"prompt":"What are the latest AI agent trends?"}'
```

The request works. Its shape matches the `POST /sessions/{id}/messages` call of the recipe's Docker and Modal tiers, since the agent image and HTTP interface are unchanged and only the surrounding machinery is new.

Now repeat the call with `BOB_TOKEN` in the `Authorization` header. The result is a 403. The gateway tied `demo-1` to alice when she created it, and it passes along only those `session_id`s that the authenticated caller owns. This authentication and ownership check belongs to the gateway: `server.py`, the HTTP server inside the agent container, leaves that auth out.